Keeping legitimate refunds from being reported as missing transactions depends on sorting by sign before reconciliation begins, with positive inflows on one side and negative outflows on the other. The negatives from the payment processor are then checked against credit memos or refund transactions in QuickBooks rather than deposits, and one is flagged only when QuickBooks holds no credit memo for it. Claude receives this procedure from month-end-prep, a skill in Anthropic's small-business plugin.